**Region codes in Zoom RTMS server URLs**

Zoom RTMS server URLs, the WebSocket signaling addresses delivered in the `server_urls` webhook field, contain airport/region codes. The Zoom plugin's RTMS webhooks reference lists five of them: `sjc` is San Jose, California; `iad` is Washington DC; `sin` is Singapore; `fra` is Frankfurt, Germany; and `syd` is Sydney, Australia. In `wss://rtms-sjc1.zoom.us/...`, for example, the code is `sjc`.